A backend developer tries to set up his own Anthropic-hosted environment for Claude Code and finds he is not permitted to, although a teammate made one earlier in the quarter. His engineering manager has been keeping informal notes on admin changes and has nothing about it.

The Compliance API holds the record. In `GET /v1/compliance/activities`, a `ClaudeOrganizationSettingsUpdated` activity lists changed settings in `updates`, and the type `claude_code_personal_environments_disabled` covers the Claude Code setting that stops members from creating personal Anthropic-hosted environments.

```json
{
  "type": "claude_code_personal_environments_disabled",
  "previous_value": false,
  "current_value": true
}
```

The name is phrased negatively, so the manager needs to read it accordingly: `current_value` set to `true` means the block is on. Both value fields are optional and can be null. Self-hosted environments are logged under another type, `claude_code_self_hosted_environments_enabled`.